**I assumed every tool in the Pine Labs One connector for Claude was a `get` call. Are there really none for setting up agents or recurring reports?**

That assumption is mistaken: the Pine Labs One connector's tool list has create, enable and delete tools too. For agents, it lists `createAutonomousAgent`, `enableAgent` and `getAgents`. Chat sessions have `createChatSession` and `getSessionMessages`. For schedules and runs, the listed tools are `createSchedule`, `deleteSchedule`, `getScheduleCount`, `getScheduleRuns` and `getRunHistory`. These line up with the connector's stated purpose of letting Pine Labs merchants manage PineAI agents, chat sessions and scheduled business reports from Claude.